**Q: What's actually inside a `StreamEvent`? Python Agent SDK.**

Four fields. `StreamEvent` is the dataclass that the Python Agent SDK (`claude-agent-sdk`) uses for partial message updates, and you only receive it when `include_partial_messages=True` is set in `ClaudeAgentOptions`.

```python
@dataclass
class StreamEvent:
    uuid: str
    session_id: str
    event: dict[str, Any]  # The raw Claude API stream event
    parent_tool_use_id: str | None = None
```

`uuid` uniquely identifies this one event, and `session_id` identifies the session. The payload is in `event`, a plain `dict[str, Any]` containing the raw Claude API stream event data. The last field, `parent_tool_use_id`, is always `None`, because stream events are emitted for the main session only.